Adding a calendar resource for Zoom Rooms means naming the calendar service that it belongs to, and the operation is `addACalendarResourceToCalendarService`. Listing a service's resources is `getCalendarResourcesByServiceId`, fetching one by ID is `getCalendarResourceById`, and deleting one is `deleteACalendarResource`. According to the partner-built Zoom plugin in anthropics/knowledge-work-plugins, these Zoom Rooms Calendar calls use the `resources` path beneath a service, relative to `https://api.zoom.us/v2`.

```
GET, POST     /rooms/calendar/services/{serviceId}/resources
GET, DELETE   /rooms/calendar/services/{serviceId}/resources/{resourceId}
```